An IT help desk agent has a slow lookup tool that answers Claude with pointers to other tools. The developer marks the first reply as still in progress, and the Messages API returns a 400 error containing ``a `tool_result` that holds a `tool_reference` block``.

The pointers are `tool_reference` blocks, and a call that returns them accepts one result only. With async tools, a running result (`status: "running"`) or a late result can't have such a block in its `content`, even as the only block.

Because the offending reply is the call's first result, the developer waits until the lookup has finished and sends one final result in its place. That result holds only the `tool_reference` blocks. Adding text, an image, or a document beside them makes the request fail with a different 400 error, `cannot be mixed with other content`.